**How to Give Claude the Discovery Record for a Case**

Claude finds patterns across a whole discovery record (the documents exchanged in litigation) only when it has that record to work from. Supplying the documents lets it go beyond summarizing files one at a time. These steps cover the setup.

1. **Decide what should be shared.** If the case involves truly confidential information, such as trade secrets or highly sensitive personal data, consider redacting those details before upload. The alternative is to use Claude only for the non-sensitive portions of discovery.

2. **Connect the tools that hold the documents.** Enable the Gmail and Google Drive integrations. Claude can then search the relevant materials kept there, including contracts, amendments, email threads, invoices and other documentation.

3. **Upload the remaining files as they are.** Additional documents can go in their native formats: PDFs, Word files, Excel spreadsheets or emails. Claude works with a variety of file types.

4. **Say what you need to understand.** Describe whom you represent, what the dispute is about and which documents you have, then state the deliverables. A prompt for a vendor dispute could include:

> Create a chronological timeline with document citations, analyze patterns around scope changes and deliverables, and identify our strongest evidence and key witnesses for depositions.

Once Claude responds, check its document citations, dates and quotes against the originals before using them in briefs or client communications.